Before pointing an existing integration at Claude Fable 5 or Claude Mythos 5, a developer at the June 9, 2026 launch had two things to strip from requests to avoid a 400 error. One was a hand-set thinking allowance, the `budget_tokens` value in `thinking: {type: "enabled", budget_tokens: N}`, known as a manual extended thinking budget. The other was assistant prefill. Neither model supported them, and either one alone was enough to trigger the error.